**We use Claude Platform on AWS. Do I fetch a Managed Agents deployment run from api.anthropic.com with a bearer key, like the regular Claude API?**

Not on AWS. The example for the beta Get Deployment Run call on Claude Platform on AWS uses a regional AWS host, signs the request with SigV4 using AWS credentials, and names the workspace in a header:

```bash
curl https://aws-external-anthropic.$AWS_REGION.api.aws/v1/deployment_runs/$DEPLOYMENT_RUN_ID \
    -H 'anthropic-version: 2026-10-21' \
    -H 'anthropic-beta: managed-agents-2026-04-01' \
    --aws-sigv4 "aws:amz:$AWS_REGION:aws-external-anthropic" \
    --user "$AWS_ACCESS_KEY_ID:$AWS_SECRET_ACCESS_KEY" \
    -H "x-amz-security-token: $AWS_SESSION_TOKEN" \
    -H "anthropic-workspace-id: $ANTHROPIC_AWS_WORKSPACE_ID"
```

The region appears both in the hostname and in the `--aws-sigv4` string. `DEPLOYMENT_RUN_ID` is the unique identifier of the run, which records one execution of a deployment. The session token goes in `x-amz-security-token` and the workspace in `anthropic-workspace-id`.